**Can last month's spend be moved to a cost center afterward?**

A team works in a claude.ai project for a month, and only then does finance label it with `cost_code` `CC-2075`. The month already spent is not added to that code in Claude Enterprise reports, because usage counts toward the value the project had when the usage occurred. The label is a project tag, and it is not retroactive, so the time to set it is before work starts. After it is set, allow some hours for reports to reflect it. Setting project tags through the Admin API is a beta feature.